`git worktree remove` is how you delete a Claude Code worktree that stays on disk after exit. A worktree is a separate working directory with its own branch, and two kinds of session leave theirs behind: one started with `--worktree --tmux`, and a non-interactive run with `-p`. Pass the worktree's path to the command:

```bash
git worktree remove <path>
```

If git refuses because the worktree is locked, run `git worktree unlock <path>` first. On Windows, a worktree containing an NTFS junction calls for Git for Windows 2.54 or later before removal.